**Q: In the Claude Code Migration Kit, I assume the code translated during the stress test gets kept as a head start on the full translation?**

No. Step 2, driven by `prompts/03-stress-test.md`, runs a dual-translation bakeoff plus a pilot run on a handful of nasty files, and its only surviving output is rule changes. In the bakeoff, one translator follows the rules and another never learns they exist.

The real translation happens in Step 3, using `prompts/04-translation-kickoff.md` and `scripts/queue_runner.mjs`. Each unit gets an implementer, two adversarial reviewers and a fixer, and the work is fanned out over a mechanical queue. The compiler is not run during this step; it waits for Step 4.